**My handler has the HTTP headers as a `Map<String, List<String>>`. How do they get into the Anthropic Java SDK's webhook check for Managed Agents?**

Convert the map into the SDK's own `Headers` type first. `Headers.builder().putAll(requestHeaders).build()` does the conversion, and the result goes to `.headers(...)` on `UnwrapWebhookParams.builder()`. The two classes are in different packages: `Headers` is in `com.anthropic.core.http`, and `UnwrapWebhookParams` is in `com.anthropic.core`.

```java
import com.anthropic.core.UnwrapWebhookParams;
import com.anthropic.core.http.Headers;

var headers = Headers.builder().putAll(requestHeaders).build();

var webhookEvent = client.beta().webhooks().unwrap(UnwrapWebhookParams.builder()
    .body(rawBody)
    .headers(headers)
    .build());
```

Supply `rawBody` as the request body that you received, without re-serializing it.